One way of allowing the Claude Console app of Claude Models on Google Cloud (Anthropic managed) grants more than the app asks for. The Console requests three scopes, yet this option doesn't hold it to them and reaches both restricted and unrestricted Google services. An administrator should first consider **Specific Google data**, or **Limited** (unrestricted services only) where the organization restricts no Google services. The option kept for when both are unusable is **Trusted**, under **Access to Google data**.